Replying in the Slack thread is how a user steers a Claude Tag session that is already running. In Claude Code, a user would interrupt Claude and edit a file or reprompt; in Claude Tag, the thread reply does that job. A correction or an extra constraint arrives as a message, and Claude folds it into the task in progress. Each thread is its own session, so the reply belongs in the thread where the task began.